An app that uses the Messages API across several clouds meets a different model list for classifier refusals on some of them. These refusals, marked by `stop_reason` set to `refusal`, come from safety checks. Comparing the two Amazon Bedrock platforms, Claude Platform on AWS, the two Google Cloud platforms and the two Microsoft Foundry hosting options leaves four models present on all seven: Claude Haiku 5.5, Claude Sonnet 5.5, Claude Opus 5 and Claude Opus 5.5.